`handle_bash_block` dispatches bash tool calls in Anthropic's Python orchestration mode example for the Claude API (`claude-opus-5-6`). It checks `restart` first and returns "Shell restarted." when that value is true. A missing, empty or non-string `command` produces an error. Otherwise it passes the command to `run_bash`, the example's local executor. The returned pair holds the output text and an error flag.

```python
def handle_bash_block(block) -> tuple[str, bool]:
    if block.input.get("restart") is True:
        return "Shell restarted.", False
    command = block.input.get("command")
    if not isinstance(command, str) or not command:
        return "bash error: no command was provided.", True
    return run_bash(command)
```